**When the message goes, the token goes with it**

On a self-written Claude fallback retry that would redeem credit, the effort message and the credit token are either both sent or both dropped. Claude Opus 4.8 gets both, unless a 400 error comes back for the message, in which case you resend with neither. Claude Sonnet 5 gets neither from the start. A retry that never had a token simply omits the message on either model. These rules exist because both models are without per-message effort.